Backup testing for self-hosted Claude Managed Agents checks a database backup before you depend on it. You load the backup into a second database and delete that database afterward, while the deployment keeps running. A load with no error counts as a pass. Never start a server on the second database. Such a server would run the backup's unfinished turns again and call your inference provider and MCP servers, and it could delete your stored files if you use the Files API.